**The sample values put the proxy's IP under `anthropic`. Is that also right for a tunnel that's already serving traffic?**

*Claude Enterprise MCP tunnel on Helm, chart egress policy enabled.*

That form is for new installs, where `networkPolicy.egress.anthropic` receives the forward proxy's port and IP ranges:

```yaml
anthropic: {port: 3128, cidrs: [10.20.0.15/32]}
```

On a running stack, a new `anthropic` value can cut the old pods' connections. Keep the current value until a second egress policy change, and allow the proxy under `networkPolicy.egress.mcpServers` instead:

```yaml
mcpServers:
  - {cidr: 10.20.0.15/32, port: 3128}
```

List your own MCP servers there too, including those in the release's namespace, because the first entry ends the default rule that allows pods in that namespace.